The plugin is installed, the old repository is open, and a contractor hired to update a shipping firm's monolithic web app is wondering what to type first. He has Code Modernization, the plugin from the Claude marketplace that guides the modernization of legacy codebases, and he needs its entry point. The answer is a single slash command:

```
/modernize
```

That command is where the plugin's guided process begins. From it, the contractor gets an assessment, an interactive map, the business rules mined from the code, and a plan for him to approve. An upgrade, a rewrite or a rebuild follows only after that plan, so typing `/modernize` opens with understanding the firm's application before the modernization itself.